Taking in what a customer typed and handing back Claude's whole Assistant response is a job that an HTTP service could perform for a support chatbot deployed in real time. Developers create that service by putting a simple API wrapper around the existing Python code. For the wrapper, Flask is one example of a suitable tool and FastAPI is another.